**Q: Which "get" tools does the IHME GBD connector have? I need the exact names.**

The Claude marketplace page for IHME GBD lists sixteen tools whose names start with `get`. IHME GBD is the connector that lets Claude answer questions from the Global Burden of Disease (GBD) database of the Institute for Health Metrics and Evaluation (IHME). In alphabetical order, the names are:

- `get_actual_vs_expected`
- `get_cause_burden`
- `get_cause_trend`
- `get_child_mortality_trend`
- `get_etiology`
- `get_fertility`
- `get_hale`
- `get_impairment`
- `get_injury_burden`
- `get_le_decomposition`
- `get_life_expectancy`
- `get_mmr`
- `get_mortality_probability`
- `get_multi_location_trend`
- `get_percent_change`
- `get_population`

The same page also lists six tools beginning with `build`, plus `check_profile_cache` and `define_term`. When you use the connector, you ask Claude in natural language, and the listing says no special commands are required.